**`response.content` and its text blocks**

`response.content` holds the content blocks of a response from `client.messages.create` in the Anthropic Python SDK. The Claude Cookbook recipe "Using Haiku as a sub-agent" (published March 13, 2024) loops over these blocks, keeps those whose `type` equals `"text"`, and concatenates their `text` values with an empty separator. The recipe applies this to the reply from Claude Opus 5.5 and stores the resulting string in `generated_response`.

```python
response = client.messages.create(model="claude-opus-5-5", max_tokens=4096, messages=messages)
generated_response = "".join(block.text for block in response.content if block.type == "text")
print(generated_response)
```